**Q: I care about keeping my TouchDesigner projects modular. From the name, td-comp-architecture in Claude's TouchDesigner plugin sounds like the skill for structuring a project into components. Is it?**

Yes, that reading is accurate. The td-comp-architecture skill in the TouchDesigner plugin for Claude is devoted to component design. Its description names five topics: baseCOMPs, extensions, custom parameters, parent shortcuts and modularity. It is intended for two occasions, namely creating COMPs (TouchDesigner's components) and structuring projects. Adding a new baseCOMP with custom parameters would be an instance of the first, and organizing a project into modular parts would be an instance of the second.